**The cold-start-interview skill's closing note**

The cold-start-interview skill belongs to product-legal, the Product Counsel Plugin in Anthropic's claude-for-legal repository. It interviews product counsel and writes a practice profile, a configuration file that records the company's review framework and risk calibration. Once the profile is written, the skill tells Claude to close with a note headed "Your practice profile learns," which says the profile gets better as the user uses the plugins. The note ends: "Ten minutes of setup gets you a working profile. A month of use gets you one that reads like you wrote it yourself."